`diffTool`, `defaultToAgentsView` and `claudeInChromeDefaultEnabled` are Claude Code keys kept in the global config, `~/.claude.json`, rather than in a settings.json file. `diffTool` chooses whether Claude's proposed file changes open in the VS Code or JetBrains diff viewer or stay in the terminal. `defaultToAgentsView` opens agent view instead of a new conversation when you run `claude` with no arguments. `claudeInChromeDefaultEnabled` turns on Chrome integration when a session starts, in the interactive CLI and the VS Code extension.